An engineer at an electronics firm is writing a Zoom-connected app for a smart TV. Buyers will use their own Zoom accounts, but the set has no browser to show a sign-in page. The `zoom-oauth` skill of the Zoom plugin for Claude, in anthropics/knowledge-work-plugins, recommends Device Authorization for this case: an app built for other users or accounts, running on a device without a browser. Its two examples are a smart TV and a Meeting SDK device.

The app type is General, and the grant type is this full string:

```
urn:ietf:params:oauth:grant-type:device_code
```

The industry name is the Device Authorization Grant, defined in RFC 8628, and the skill's decision tree labels it the Device Flow. Had her hardware included a browser, the skill would have pointed to User Authorization with `authorization_code` instead.